**So I've got this little dice widget showing up from my MCP server, and I'd love a button in it that rerolls. Can the widget run my tool by itself?**

It can, through the host. The MCP Apps SDK's JavaScript browser client, `App`, has a `callServerTool` method that lets an MCP App UI call a server tool again and receive the result. Claude's MCP Apps quickstart wires its **Roll again** button this way:

```js
$("again").onclick = async () => show(await app.callServerTool({ name: "roll_dice", arguments: lastArgs }));
```

Here `app` is the `App` instance, `$` looks up an element by ID, `lastArgs` holds the most recent arguments saved from `app.ontoolinput`, and `show` draws a result. The same `show` function also handles `app.ontoolresult`, so first rolls and rerolls render identically.